**After the reviewer clicks approve**

A person approves a refund call, and the client's own refund function is ready. It should not start yet. For a Claude Managed Agents session that was created with async tools (the agent keeps working while calls wait), the client first sends its approval, keeps the call among those pending, and goes on reading the stream. The custom tool begins when the server's echo of that approval comes back. This sequence applies to custom tool calls whose `evaluated_permission` is `ask`, and the approval itself is the `user.tool_confirmation` event.